The share used that Claude Desktop shows for a limit comes from one of two fields in the LLM gateway's `GET /api/oauth/usage` response. For a 5-hour (`session`) or weekly (`weekly_all`) limit, it is the 0-to-100 value of `percent` in the `limits` entry. For a `spend` limit, the app reads `utilization` inside `extra_usage` rather than the entry's `percent`. With the following object, the spend limit appears as 54% used:

```json
"extra_usage": {"is_enabled": true, "monthly_limit": 50000, "used_credits": 27140, "utilization": 54, "currency": "USD"}
```